Without access to the usage and cost reports, and without any usage logs, a Claude API application has nothing against which to measure a caching, effort or model change. The remedy is a diff that records usage from each response, classed as a free win since output quality is untouched. Every cost lever applied afterward is then measured from those records. The field to log is `response.usage`.